To guess the beta class name for a Message Batches type in the Claude Java SDK, first ask whether the class describes what is sent or what comes back. Message Batches are Messages API requests processed asynchronously. A class holding call parameters keeps its name and moves package, which is why beta code still says `BatchCreateParams` and `BatchResultsParams`, imported from `com.anthropic.models.beta.messages.batches`. A class holding results is renamed with a prefix, giving `BetaMessageBatch` and `BetaMessageBatchIndividualResponse`.